`session.start` and `session.end` are two session events hooked by Claude Code's `telemetry` mod, the built-in plugin that queues first-party analytics rows and sends them in batches. At `session.start`, the mod learns whether a person is at the prompt. At `session.end`, it sends whichever rows are still waiting in the queue.